# Decision guide: how much of Code should a device offer?

Code is the Claude Code interface built into Claude Desktop on third-party (3P), and it's on by default. An administrator shapes it in the configuration deployed to each device.

| Goal | Setting | Result |
|---|---|---|
| No Code at all | `isClaudeCodeForDesktopEnabled` set to `false` | Users can't open Code, and the Claude tab is unaffected. |
| Nothing but Code | `desktopHome` set to `off`, with Code kept on | Users get only Code. |
| Code without nested sessions | Two tool names added to `disabledBuiltinTools` | Claude can't start separate sessions for a task. |

**If a team has no use for Code,** take the first row, and don't treat it as cleanup. Existing Code sessions and their conversations remain on users' devices after Code is turned off. If you set `codeSessionRetentionDays`, the app continues to delete them after a period without activity.

**If a team works only in Code,** take the second row. It depends on Code staying on, so don't set `isClaudeCodeForDesktopEnabled` to `false` for these devices.

**If the concern is only Claude opening extra sessions,** turning off Code is more than you need. A nested session is a separate session that Claude starts for a task, and it's blocked by adding `mcp__ccd_session__start_session` and `mcp__ccd_session__hand_off_to_session` to `disabledBuiltinTools`. Before choosing this, note that the block also covers a user's explicit request for a nested session and attempts made from inside one.